A general-purpose registry or catalog of Model Context Protocol (MCP) servers already has an owner, the Registry Working Group. Ideas for that kind of listing therefore go to the Registry WG. Because of this ownership, the topic is excluded from the scope of the group that defines Server Cards and their discovery, the MCP Server Card Working Group.